Update User Profile, in the Claude platform's User Profiles API, changes the details of an existing user profile, the record of an end customer that a platform has registered. It uses the POST method with the profile's ID in the path:

```
POST /v1/user_profiles/{user_profile_id}
```

Only the fields included in the call are changed. Any field that the caller does not send keeps the value it already had.